"Recordings + Transcripts" is one heading in the forum-questions checklist of the Zoom plugin's rest-api skill, in Anthropic's knowledge-work-plugins repository. It lists three common asks about the Zoom REST API. One is downloading recordings, where the issues are `download_url` authentication and redirects. Another is bulk download across an account or across users. The last is getting transcripts and knowing about transcription availability.